**Worked example: reading the sample results bullet**

`report-structure.md` is a reference file of the earnings-analysis skill, part of the earnings-reviewer agent plugin in Anthropic's anthropics/financial-services repository. It lays out, page by page, the templates and formatting rules for a DOCX earnings update, with placeholder figures throughout. On page 1 it shows this sample bullet:

```
■ **Results beat on strong [segment/geography/product], maintaining positive momentum**

Q[X] revenue of $X.XB exceeded our $X.XB estimate by X% and consensus by X%,
driven primarily by [specific driver]. [Segment] revenue grew X% YoY (vs. our
X% estimate), while [segment] grew X% (vs. X% estimate). Management highlighted
[specific products/initiatives] as key growth drivers and maintained confident
tone on outlook. The beat demonstrates [thesis point], reinforcing our positive
view.
```

The first sentence measures quarterly revenue against two yardsticks, the firm's estimate and consensus, and names the specific driver. The second sets segment growth year over year (YoY) against estimates. The third reports what management highlighted, and the last links the beat to a point in the investment thesis.

This is one of the 3-4 Investment Impact bullets that the page requires, all built the same way: a ■ character, a bold header and a full paragraph. The other three examples deal with the YoY margin change in basis points, with guidance that was raised, maintained or lowered and its implication, and with the rating and price target.

The ■ mark also appears higher on the page in the quick summary box, where it introduces three key takeaways limited to one sentence each. That box carries the BEAT, INLINE or MISS label and lists reported, estimate and variance, in dollars and percent, for revenue and adjusted earnings per share.